**Finding the most recently created external key config**

Someone who wants the latest external key config in an organization on the Claude API only needs the first entry of the first page of results, because the listing runs from newest to oldest by creation time. The oldest config sits at the end of the final page. This ordering belongs to List External Keys, the beta organization endpoint reached with `GET /v1/organizations/external_keys`.